**Q: Can our OTEL collector capture what Claude actually replied in Word or Outlook?**

Only when the Claude for M365 collector is delivered by an administrator-managed settings document, such as the one Claude for Government delivers. Standard custom collector setups do not include assistant response text. In the managed case, the administrator selects the Claude's responses content category. The reply is then recorded as `response` on each model call's span (spans are sent only while traces are on). An `office_agent.assistant_response` log record is also sent for each completed model call whose reply contains text. That record carries `event.name`, `response`, `response_chars`, `model`, `request_id`, and the same surface, session, member, and organization attributes as its model call.